**Worked example: claims processing from C to Java**

Anthropic's Code Modernization Playbook illustrates language migration with a sample scenario in which an unnamed insurance company used Claude Code to migrate its C-based claims processing system to Java. The team's first step was to have Claude analyze the existing architecture. Claude created detailed diagrams that revealed hidden dependencies and business logic.

The illustrative C program defines status codes as characters, and its `ClaimRecord` struct stores amounts as `double` fields:

```c
#define APPROVED 'A'
#define DENIED 'D'
#define PENDING 'P'
```

```c
    double      claim_amount;
    double      deductible;
    double      coverage_limit;
```

The Java version begins like this:

```java
@Service
@Transactional
public class ClaimProcessingService {

  @Data
  @Builder
  public static class ClaimRecord {
    private Long claimId;
    private String policyNumber;
    private BigDecimal claimAmount;
    private BigDecimal deductible;
    private BigDecimal coverageLimit;
    private ClaimStatus approvalStatus;
  }
```

Monetary amounts have become `BigDecimal`, and a `ClaimStatus` type has taken the place of the character codes. The body of the `processClaim` method runs the original business steps in order and then does two new things:

```java
    validateClaim(claim);
    calculatePayout(claim);
    updateClaimStatus(claim);

// Modern additions: async processing, event publishing
    publishClaimEvent(claim);
    return claimRepository.save(claim);
```

Validation, payout calculation and the status update are carried over from C. The claim event and the repository save are additions.

This pattern matches the playbook's general claim that agentic coding tools support complex language migrations that preserve business logic while gaining modern language benefits. The same C-to-Java path appears among its other examples, where banks migrate transaction processing systems to enable cloud deployment. The remaining two are VB6 to C#/.NET for web interfaces, and Perl pipelines to Python frameworks that integrate with modern data science tools.